To have a report ready when the oncall shift turns over, a team normally schedules the handoff as a routine, though anyone can also request it manually. Claude assembles a summary and posts it directly as the report; the outgoing oncall makes corrections in place, the incoming oncall is taken through what remains open, and Claude notes the takeover. It happens in the Slack monitoring channel, or from an incident channel. Anthropic's claude-tag-oncall plugin names this skill `oncall-handoff`.